**Keeping a Claude Code task going after the laptop closes**

Suppose your project sits on a cloud VM, or you want a task to continue once you shut your laptop. Both needs call for Claude Code to run somewhere other than the computer in front of you. Claude Desktop handles this by connecting over SSH: the app stays on your computer as the place where you work, and Claude Code runs on the dev box or VM. The feature is called an SSH session.